**Q: I'm staffing the team that will handle reviews after our Enterprise Frontier Safeguards rollout. What lands on their desk, and is any traffic out of their reach?**

In a Claude Platform workspace configured with Enterprise Frontier Safeguards (EFS), your team receives a Safety Case to review in place of Anthropic's team. Anthropic Human Review, in which Anthropic's own reviewers look at what automated safety monitoring finds, is always off in such a workspace. Make sure you've read the guidance on reviewing Safety Cases before review is turned off.

Batch API traffic is out of reach: your team can't review batch requests in an EFS workspace. Anthropic still stores those batches, as it does whether Anthropic Human Review is on or off.